**Preparing an old laptop for a memory tutorial**

Mei-Lin, a bootcamp student, wants to build a shopping assistant that remembers returning customers. Her laptop has a Python setup she has not touched in a long while, and she wants to know what to check before she starts.

She is following the Claude Cookbook guide "Build agents that remember your users" (April 24, 2026), which uses memory stores, the persistent text-file containers in the Claude Managed Agents public beta. The guide has three prerequisites:

- An Anthropic API key with access to the Claude Managed Agents beta, set as the `ANTHROPIC_API_KEY` environment variable.
- Python 3.11 or later.
- A recent release of the Anthropic Python SDK, because memory store methods require one.

The guide's notebook installs the SDK this way:

```python
%pip install -q "anthropic>=0.91.0"
```

From a terminal, either of these commands also installs it:

```
uv add anthropic
# or: pip install -U anthropic
```